Vibecode, the phone-based app builder, chose Claude after defining what it needed from a model. It had to reliably produce clean code in React Native, a framework for mobile apps, handle complex backend systems, and orchestrate multi-file projects, all while maintaining consistency on mobile devices. Anthropic's case study says Claude's capabilities in code generation, multi-file reasoning, tool use, and agentic workflows made it Vibecode's choice for production-quality mobile app development.